**Added a variable to `.env` and ran `docker compose restart`. My self-hosted Claude Managed Agents server still doesn't see it. Why?**

Two things can cause this. First, `.env` alone isn't enough: the server container receives only the variables named in the `environment:` list of the `cma-server` service in `docker-compose.yml`. Second, a restart doesn't reread `.env`.

To pass a new variable, such as a credential, into the Compose stack:

1. Add the variable's name to the `environment:` list of the `cma-server` service.
2. Set its value in `.env`.
3. Bring the stack up again:

```bash
docker compose up -d
```

Reserve this route for values meant for the environment. A setting that belongs in `compose.config.yaml` should stay there unless the documentation says otherwise.